A crossword publisher's developer has hand-built HTTP requests for following the clue-writing helper and would rather use library calls. Two views are needed: what the helper did earlier, and what it is doing now.

For Claude Managed Agents (beta), the Python SDK has one method per view. The helper's work lives in a session thread, the per-agent part of a multiagent session. Both methods take the thread ID positionally and `session_id` as a keyword.

Past events come from `list`, and each one has `type` and `processed_at`:

```python
for event in client.beta.sessions.threads.events.list(
    thread.id,
    session_id=session.id,
):
    print(f"[{event.type}] {event.processed_at}")
```

Live events come from `stream`, which is a context manager:

```python
with client.beta.sessions.threads.events.stream(
    thread.id,
    session_id=session.id,
) as stream:
    for event in stream:
        print(event.type)
```

The stream doesn't replay earlier events, so it can't replace the list.